Sensor alerts at a greenhouse-monitoring company are summarized by Claude, and the operations developer keeps a curl script that inventories the company's Anthropic organization. With her `sk-ant-admin...` key it reads members and workspaces, but every request about machine identities and CI sign-in setup is rejected.

Those requests hit the three OAuth-only resources of the Claude Platform Admin API: service accounts (`/v1/organizations/service_accounts`), federation issuers (`/v1/organizations/federation_issuers`) and federation rules (`/v1/organizations/federation_rules`). The issuers and rules belong to workload identity federation (WIF), which automated workloads use instead of an interactive login. All three resources reject API keys and require an `org:admin` OAuth token sent as a bearer token:

```bash
curl https://api.anthropic.com/v1/organizations/service_accounts \
  -H "authorization: Bearer $ANTHROPIC_AUTH_TOKEN" \
  -H "anthropic-version: 2026-10-21"
```

Moving the admin key into the `authorization: Bearer` header does not help, because it is still an API key. curl needs the `anthropic-version` header on every request.